An auction-catalog company's developer can't find its connector in the Claude Console, so she has no way to try account creation before launch.

For sign-up from your connector (part of the signing in with Claude beta), a missing connector or test button has these possible causes:

- Her Claude account lacks the Console Admin role or a role that manages the listing. It needs both.
- The listing isn't published, isn't **Verified**, or has more than one server address.
- The listing's **Authentication requirement** isn't **Always required**.
- The connector displays a form in Claude before it connects, such as a region picker, a server URL field, or another required field.

The form matters beyond testing, because it also stops the **Continue with Claude** dialog box from appearing for users.